Signing the JWTs that authenticate a Zoom co-browsing session takes a credential that must never reach the browser, and that credential is the SDK Secret, which stays server-side only. A different value fills the token's `app_key` claim and sits openly in the CDN URL that loads the library. That one is the SDK Key, a public credential that is safe in client-side code. The zoom-cobrowse-sdk skill states both rules for the Zoom Cobrowse SDK.